Pull requests on a tech lead's team wait days for a reviewer, and features queue behind one another. He looks for how a larger organization tackled both delays. Anthropic's case study on Rakuten names two Claude Code workflows. The first is AI-powered code review, which gives instant feedback on pull requests; the case study says it improves code quality and development speed. The second is parallel development, which runs multiple Claude Code sessions simultaneously to eliminate bottlenecks and accelerate feature delivery. With these augmented workflows, according to the case study, Rakuten's teams ship features in days instead of weeks.